**Worked example: one question through a RAG pipeline for Claude**

This example from Claude Academy follows retrieval-augmented generation (RAG), in which an application retrieves document text and passes it to Claude. It uses an imaginary embedding model that always returns two numbers: how much a text talks about medicine, and how much it talks about software engineering.

*Chunk and embed.* The report is split into one chunk per section, and each chunk is converted into an embedding (a numerical vector). Medical Research becomes [0.97, 0.34], with the word "bug" raising its software score. Software Engineering becomes [0.30, 0.97], where "infection vectors" adds a medical connotation.

*Normalize.* Each vector is scaled to a magnitude of 1.0 before storage, giving [0.944, 0.331] and [0.295, 0.955]. An embedding API typically performs this scaling automatically.

*Embed the query.* A user asks, "I'm curious about the company. In particular, what did the software engineering dept do this year?" The same embedding model that handled the chunks returns [0.1, 0.89], which normalizes to [0.112, 0.993].

*Compare.* Cosine similarity, the cosine of the angle between two vectors, is 0.983 against Software Engineering and 0.398 against Medical Research, so Software Engineering is retrieved.

*Build the prompt.* The question and the retrieved chunk are combined for Claude. With a question about bugs, the prompt looks like this:

```
Answer the user's question about the financial document.

<user_question>
How many bugs did engineers fix this year?
</user_question>

<report>
## Section 2: Software Engineering
This division dedicated significant effort to studying various infection vectors in our distributed systems
</report>
```